**How to follow pending shares with the Compliance API**

A pending share is a share of a project or skill made for an email address that doesn't yet belong to an organization member. The Compliance API activity feed records both its creation and its early withdrawal.

1. Request the two activity types with the `activity_types[]` filter. This filter can't be combined with `exclude_activity_types[]`.

```
GET /v1/compliance/activities?activity_types[]=pending_share_created&activity_types[]=pending_share_revoked
```

2. Keep paging until `has_more` is `false`. A page can hold fewer than `limit` activities while more remain.

3. Read each `pending_share_created` activity. `invitee_email` is the address the share was made for, `resource_id` is the tagged ID of the shared resource, and `resource_type` says what type of resource it is. `role` is the role that will be granted when the invitee joins the organization.

4. Read each `pending_share_revoked` activity, which means that the share was revoked before the invitee joined. It has `invitee_email`, `resource_id` and `resource_type`, and it has no `role`.

5. Use the common fields for context. Both activities have a `type` and an `actor`, which is an `APIActor`, `UserActor`, `UnauthenticatedUserActor` or another actor kind. The fields `id`, `created_at`, `organization_id` and `organization_uuid` are optional.

This Python function formats either activity from its parsed JSON:

```python
def describe_share(activity):
    target = f"{activity['resource_type']} {activity['resource_id']}"
    email = activity["invitee_email"]
    when = activity.get("created_at")
    if activity.get("type") == "pending_share_created":
        return f"{when}: {target} pending for {email} as {activity['role']}"
    return f"{when}: {target} share for {email} revoked"
```